**Locating chat history among hashed IndexedDB folders**

Picking out the Claude Office add-in's conversations on a Mac means finding the right entry in an origin folder's `IndexedDB` directory, where the chat history has no readable name. It is named with a SHA-256 digest written in uppercase. As the claude-for-msft-365-install plugin's export-data guide explains, the input to that digest is the text `claude-chat-history`, and the value to look for can be computed in a terminal:

```bash
printf 'claude-chat-history' | shasum -a 256
```